**Worked Example: Matching Merchant Questions to Razorpay Plugin Tools**

A merchant has added the Razorpay plugin to Claude. The plugin lets the merchant query payments, orders, refunds and settlements through natural conversation, and also track QR code transactions, monitor payment links, review payout history and generate settlement reconciliation reports. This example matches a series of questions to the plugin's tools by reading the tool names.

**"Show me my orders."** The order group contains `fetch_order`, `fetch_all_orders` and `fetch_order_payments`. A request for orders in general corresponds to `fetch_all_orders`, while a question about one order corresponds to `fetch_order`.

**"Which payments belong to this order?"** The name `fetch_order_payments` joins the two subjects.

**"Tell me more about that payment."** The payment group has three tools: `fetch_payment`, `fetch_all_payments` and `fetch_payment_card_details`. The first name refers to a single payment and the third to card details.

**"Is there a QR code linked to this payment?"** Five tools concern QR codes:

- `fetch_qr_code`
- `fetch_all_qr_codes`
- `fetch_qr_codes_by_customer_id`
- `fetch_qr_codes_by_payment_id`
- `fetch_payments_for_qr_code`

With a payment ID in hand, the matching name is `fetch_qr_codes_by_payment_id`. Starting from a customer ID instead points to `fetch_qr_codes_by_customer_id`.

**"What payments came through that QR code?"** Here the direction is reversed, from a QR code to its payments, and the matching name is `fetch_payments_for_qr_code`.